**Q: I'm fairly new to Zoom integrations. My understanding is that my app gets notified about a recording and only then goes and asks Zoom for the files. Have I got that right?**

You have, and that is how the recording pipeline example in the Zoom plugin begins. The plugin is a partner-built Claude plugin in Anthropic's `knowledge-work-plugins` repository. In its example, the first step is to subscribe to recording-related webhooks, which are the notifications you are describing, and it names `recording.completed` as one such event. The second step happens when the webhook fires: the app fetches the recording files through Zoom's recordings endpoints. Downloading the files with authenticated requests and storing them in your own system come after those two steps.